**Can Claude pull in the whole text of a URL I give it, including links that point to PDFs?**

Yes. The web fetch tool on the Claude Platform is built for this job. It lets Claude retrieve the full content of specified webpages, and it handles PDF documents too. That suits a case like yours, where you already know which page or report Claude should read and want its complete text available for the answer. Anthropic launched the web fetch tool in beta on September 10, 2025.